**Loading WebAssembly in a Claude Code mod**

A Claude Code mod can use a WebAssembly file such as `engine.wasm`, as long as the file is no larger than 64 MiB and Claude Code is at v2.1.326 or later. The mod first needs a module to hand to `WebAssembly.instantiate`, and it gets one from `compile` in the `$.wasm` namespace of the mods API, which hooks receive as `$`. Give the path as a string literal, measured from the calling file.

```javascript
const engine = await WebAssembly.instantiate(await $.wasm.compile('./engine.wasm'))
```